A contracts manager at a software firm set up her team's positions only for deals where the firm is selling. Now she submits an office-equipment supplier's agreement and wants to know whether the review can go ahead. Under the vendor-agreement-review skill in Anthropic's commercial-legal plugin (repository anthropics/claude-for-legal), it cannot proceed yet. The skill has Claude read the matching section of the config, either `### Sales-side playbook` or `### Purchasing-side playbook`, and note in the output which side was applied so the reviewer knows which playbook was used. If the matching side reads `[Not configured]`, Claude is to stop and tell the user to run this command first:

```
/commercial-legal:cold-start-interview --side <side>
```

Because her counterparty supplies goods, the firm is purchasing-side, and that is the side she needs to configure.